**Comparison: raw data beyond camera video in the Zoom Windows Meeting SDK**

Besides camera frames, the Zoom Windows Meeting SDK exposes several other kinds of raw meeting data. The Zoom plugin's raw video capture guide describes them as follows.

| Data | How it arrives | What it contains |
|---|---|---|
| One participant's audio | `onOneWayAudioRawDataReceived(AudioRawData* data_, uint32_t node_id)` | PCM audio for a single user; telephone participants are not supported |
| Mixed audio | `onMixedAudioRawDataReceived(AudioRawData* data_)` | PCM audio of the whole meeting, as you would hear it |
| Screen share | `IZoomSDKRendererDelegate::onRawDataFrameReceived()` | Share content in place of camera video |
| Alpha mask | Alongside raw video frames | A mask for removing participant backgrounds |

Audio has its own delegate and helper. Both audio callbacks belong to `IZoomSDKAudioRawDataDelegate`, so an application writes a subclass of it (here `ZoomAudioRawDataDelegate`) and subscribes through the audio helper:

```cpp
IZoomSDKAudioRawDataHelper* audioHelper = GetAudioRawdataHelper();
ZoomAudioRawDataDelegate* audioDelegate = new ZoomAudioRawDataDelegate();
audioHelper->subscribe(audioDelegate);
```

Screen share, by contrast, needs no new delegate type. It is separate data from camera video, requested by passing a different type constant to the video helper:

```cpp
videoHelper->subscribe(userId, RAW_DATA_TYPE_SHARE);
```

The alpha mask carries an extra access condition. Alpha channel mode, which produces it, works with raw data capture and can be turned on only by a meeting host who has a raw streaming token. Its stated purpose is placing participants in custom virtual environments.